**I support our Claude for Government rollout. When a connector won't connect in Claude Desktop, is the reason always in the log file?**

Not always, because it depends on the cause. When **Connect** shows "Connection to server failed. You can try again." and the sign-in provider doesn't list the redirect URI for your registered app, the provider's own error page opens in the member's browser. Ask the member what the browser showed.

For the other two first checks, the member's `main.log` records the reason. Those cases are a device that can't reach the server's address and a callback port that another program is already using.